**Short version please: `bedrock-mantle` to Claude Platform on AWS. What changes in each request?**

Four things change, and the body format is not among them. Claude in Amazon Bedrock (`bedrock-mantle`) already accepts Messages API request bodies and already streams over SSE (server-sent events), and Claude Platform on AWS does the same. The edits are these:

1. The base URL moves from `bedrock-mantle.{region}.api.aws` to `aws-external-anthropic.{region}.api.aws`.
2. The SigV4 service name moves from `bedrock-mantle` to `aws-external-anthropic`.
3. Model IDs change, so `anthropic.claude-haiku-4-5` becomes `claude-haiku-4-5`.
4. Inference and resource requests gain the required `anthropic-workspace-id` header.

This short list applies only to `bedrock-mantle`. Integrations built on the InvokeModel or Converse API (`bedrock-runtime`) must also rewrite their request and response shapes to the Messages API format.